A technical writer has a Claude Desktop task that pulls the team's documentation repository from Azure DevOps with `git`, using the SSH address that a colleague gave her long ago. She wants it to keep working in the new year.

She should change that address now. Claude Desktop v19.39161.1 (2026-12-17) deprecated connections from commands in chats and tasks to servers that support only the original Diffie-Hellman (DH), a key-exchange method, or a DSA key. The release warned that these connections could stop as early as January 4, 2027, and that `git` over SSH with Azure DevOps and AWS CodeCommit could stop too. For those two services it advised `https://` URLs, so she replaces the repository's SSH address with its `https://` one before that date.